Production traffic that fits within the token limits for Claude Opus 5.5 may not fit once it points at Claude Fable 5.2. The two models don't share one limit, and at every tier the token allowance for Claude Fable 5.2 is the smaller one. The check to make ahead of the cutover is a comparison of your expected volume with the Claude Fable 5.2 rate limits for your tier.